**I came across Smartling in the Claude plugin marketplace and I can't tell what I'd actually be adding. Is it a separate translation app that I open on its own?**

No, it works inside the AI assistant. The Smartling plugin is an MCP server, and its purpose is to bring the translation and localization tools of Smartling, a cloud-based translation management platform, into the assistant. Once it is added, a user can translate content from there and can also manage Smartling projects, jobs and quality issues. The listing sums it up in one line: "Translate content and manage Smartling projects, jobs, and quality issues directly from your AI assistant."